**The two-way check on each result**

The removal and addition check tests each result of a measured latency search from both sides. Such a search compares many latency changes to a Claude API workload on an eval, in passes that run several configurations over the same tasks. Within the passes that run a result, every kept change is taken out once. Those passes also put in, once each, the changes that were left out of the combinations (sets of changes switched on together) and the changes that have not yet been run against the eval.